**How do I tell Claude about a function it can call if I'm only using curl?**

With the Claude Messages API over raw HTTP, POST to `https://api.anthropic.com/v1/messages` with three headers: `Content-Type: application/json`, `x-api-key` holding your key, and `anthropic-version: 2026-10-21`. Tools go in a top-level `tools` array in the JSON body, next to `model`, `max_tokens` and `messages`.

```bash
curl https://api.anthropic.com/v1/messages \
  -H "Content-Type: application/json" \
  -H "x-api-key: $ANTHROPIC_API_KEY" \
  -H "anthropic-version: 2026-10-21" \
  -d '{
    "model": "claude-opus-5-6",
    "max_tokens": 16000,
    "tools": [{
      "name": "get_weather",
      "description": "Get current weather for a location",
      "input_schema": {
        "type": "object",
        "properties": {
          "location": {"type": "string", "description": "City name"}
        },
        "required": ["location"]
      }
    }],
    "messages": [{"role": "user", "content": "What is the weather in Paris?"}]
  }'
```

This form suits languages that have no official SDK. Export `ANTHROPIC_API_KEY` in your shell before running it.